# Test plan: input checks for a marketplace validation client

This plan covers a client that calls the two marketplace validation endpoints of the Plugins API (Claude Enterprise only, with an Enterprise Admin API key holding `read:plugins` or `write:plugins`). Each row gives an input and the server's expected response.

**`POST /v1/organizations/plugin_marketplaces/validate_repository`**

| Input | Expected |
| --- | --- |
| `https://github.com/example-org/claude-plugins.git` | Accepted |
| Body is a JSON array instead of an object | `400` |
| A field other than `repository_url` and `ref` | `400` |
| `repository_url` omitted, or 2,049 characters long | `400` |
| URL with embedded credentials | `400` |
| URL on another host, ending in `/tree/main`, or using port 8443 | `400` |
| `ref` is `""`, has 256 characters, or is `main..dev` | `400` |
| `ref` is `fix #12` | `400` |
| `ref` is `release/2.0+rc_1` | Accepted |
| `ref` is well-formed but no such branch exists | Success, `valid: false` |

The URL must have the form `https://github.com/{owner}/{repo}`, and ports 443 and 80 are the only ones allowed. A `ref` may use ASCII letters, digits, `.`, `_`, `-`, `+`, and `/`. For the last row, assert that `manifest_error` says the branch was not found and that the client does not expect an HTTP error.

**`POST /v1/organizations/plugin_marketplaces/validate_archive`**

| Input | Expected |
| --- | --- |
| Body is not `multipart/form-data` | `400` |
| No `archive` part, or two of them | `400` |
| `archive` sent without a file name, or not as a file part | `400` |
| Any additional form field | `400` |
| `archive` part or declared body length over 32 MB | `413` |

The client should tell the user to fix and resend after a `400`. After a `413`, it should suggest trimming the archive or validating the repository by URL.